A Claude API request that names fallback models can come back refused without any retry having taken place. One cause is the refusal category: `reasoning_extraction` and `general_harms` are always left out of the API's retries. Another is that Anthropic may have excluded a further category for that particular model. Both cases are exclusions from server-side fallback, the mechanism that otherwise retries refusals on a different model.